**Background agent notifications and draft PRs in `claude agents`**

`claude agents` gained background agent notifications in Claude Code 2.1.198. A session that needs input or finishes fires the `Notification` hook with one of two values:

```
agent_needs_input
agent_completed
```

The release also changed how background agents launched from `claude agents` wrap up. When they finish code work in a worktree, they commit, push and open a draft PR instead of stopping to ask.